**Got a 400 deleting the only version of a custom Agent Skill. This used to work. Bug?**

No, the Claude Skills API deletion rules flip when you stop sending the `skills-2025-10-02` beta header. Without it, removing a Skill's sole version returns a 400 error. Either upload a replacement version first or delete the Skill itself. Be careful with the second option: `DELETE /v1/skills/{skill_id}` now removes the Skill and all of its versions in one call.

Under the beta header the behavior is the opposite. Deleting the only version is allowed and leaves a Skill with no versions, while deleting the Skill returns a 400 error as long as any version exists. If that refusal served as your safeguard, add a check of your own.